`ANTHROPIC_API_KEY`, `ANTHROPIC_AUTH_TOKEN` and an `ant auth login` profile are the credential sources that the Anthropic Python SDK resolves from the environment when its client is constructed with no arguments. For local development with Claude Managed Agents, this argument-free form is preferred to writing a key into the code.

```python
import anthropic

client = anthropic.Anthropic()
```

An explicit key is also accepted, as in `anthropic.Anthropic(api_key="your-api-key")`, but that form is reserved for cases where one specific key must be injected.